**Two users each deleted a Claude in Chrome conversation. I can still read one through the Compliance API, and the other is empty. Inconsistent behavior?**

It's consistent once you sort them by how each conversation ran. A local session, from the classic side panel or a scheduled shortcut on the user's machine, stays after capture. Deleting the conversation, or the scheduled shortcut that started it, doesn't remove it.

A side panel conversation that ran as a remote session (Cowork in the cloud) or as a chat behaves differently. After the user deletes it, the Compliance API no longer returns its message content.

Retention can also remove conversations before you get to them. For both reasons, a Claude Enterprise organization should run its Claude in Chrome export on a regular schedule.